A substitute teacher has been caught out before by a plan that mentioned a graphic organizer missing from the students' handouts. She wants a plan whose task list matches what is actually printed.

Anthropic's `k12-lesson-differentiation` skill tells Claude to write the Worksheet tasks row of a social studies Tier Design table last. Claude is to read each tier's final worksheet top to bottom and name every printed task in order, in at most 40 words per cell. The list includes tasks with their printed scaffolds, such as "Source A read (annotation guide), Sourcing organizer, Claim paragraph", then tier-only add-ons by their printed headings, the exit ticket, the "If you finish early" anchor task and the Reflect prompt.

Items are listed without restating their text. Nothing unprinted may be named, which rules out "on request" supports and organizers the worksheet dropped, and one tier's cell is never copied from another's.